The login server that hands out access tokens needn't appear among a Claude Tag credential's hosts. With an `oauth2_jwt_bearer` credential whose `allowed_hosts` is just `crm.example.com`, Claude Tag can still exchange the JWT at `login.example.com`, since that call comes from Claude Tag and not from Claude. The address goes in the required `token_endpoint` field of `auth`. The beta Claude Tag API (Claude Enterprise organizations only) wants an HTTPS URL there, free of any query, fragment, username, or IP address.